The Open Targets connector for Claude, which gives access to the Open Targets Platform's target-disease association data, is suited to target discovery scientists who are identifying novel therapeutic targets. It is also meant for research directors, team or project leads and portfolio managers, whose use of it centers on strategic decision-making and portfolio management.